**Requests with no credential from a PHP client, despite `ANTHROPIC_API_KEY`**

A PHP client can send Claude API requests with no credential while `ANTHROPIC_API_KEY` is set. In the Anthropic PHP and Ruby SDK releases for API version `2026-10-21`, any explicitly supplied credential shuts out environment variables and on-disk profiles. PHP regards an empty string as supplied, so the line below blocks the fallback and has nothing to send. The values that mean "not passed" are `nil` in Ruby and `null` in PHP.

```php
$client = new Client(apiKey: '');
```